`user.interrupt` has limited reach in a Claude Managed Agents (beta) session with dynamic workflows. It ends no workflow run, and when its `session_thread_id` names a thread belonging to a run, it stops nothing. The event closes pending tool calls on other child threads, but you shouldn't rely on it to close the pending tool calls of a run's thread.